**Q: We've somehow got hundreds of near-identical agents in Claude Managed Agents. Our web handler creates an agent, then a session, for each incoming request. Related?**

That handler is the cause. Calling `agents.create()` inside a function that runs per request is an anti-pattern, and the same goes for calling it per cron tick or at the top of every script run. An agent is a persisted object, so each call leaves another one behind.

The pattern costs you in three ways. Orphaned agent objects accumulate, every invocation pays the latency of creating an agent, and the versioning model is defeated because you keep making new agents instead of updating one.

Move `agents.create()` into a one-time setup step and persist the ID in config, an environment variable or a database. The handler should then call only `sessions.create()`, referencing that stored ID.